Command output on stdout and stderr, error messages and large file contents all consume tokens when Claude works with shell commands through the Claude API. There is also a fixed input cost, separate from the tool use system prompt that each model requires whenever a tool is present. On Claude 4.6 and earlier models it is 244 tokens; on Claude Mythos Preview and Claude 4.7 and later models it is 325. That fixed amount is the cost of the bash tool definition.